After a round of supplier paperwork, Grace, who handles admin for a design studio, finds the new contracts sitting loose in her Documents folder. She wants everything for one supplier in a single place, without dragging files around by hand.

Claude can do this tidying in Cowork, a workspace in Claude that reaches local files through the Claude Desktop app while it is open. In a follow-up prompt, Grace can have Claude create a dedicated folder, move or copy onboarding documents into it, and save new files. For a vendor called Meridian Solutions, whose master service agreement (MSA) Claude has already generated, she writes:

```
Create a folder called Meridian-Solutions in ~/Documents/Vendors and move the MSA there. Also save a copy of their contact details as a text file.
```

One request covers the folder, the move and the new text file.